A workspace administrator at a marketing agency has rolled out Claude Tag. The analytics team's Slack channel should be able to reach the reporting system, while the general chat channel should not, and he wants to make that choice himself.

In Claude Tag, admins use federated agent access to choose which Slack channels can reach a system, so that is the control he needs. Claude Tag supports Workload Authorization Grant (WAG), an open standard built on OAuth that lets agents access tools and systems with a traceable identity and scoped access. As an agent platform, Claude Tag gives each agent its own short-lived credential, with no shared keys. As of December 8, 2026, WAG was available in Claude Tag as a public beta, and the Claude Tag docs were the place to get started.